Having installed the agent server on her own hardware, the developer of a sailing club's passage-planning assistant assumes that she alone decides how long prompts and answers are kept. She never changed which service answers the model calls.

In self-hosted Claude Managed Agents, that service is the inference provider, and the default is the Claude API. With the Claude API, the data retention agreement and settings that her organization has with Anthropic apply to what the server sends to the model and what the model returns. Anthropic's standard retention is in its [commercial data retention policy](https://privacy.claude.com/en/articles/7996866-how-long-do-you-store-my-organization-s-data).

If an organization has a legacy zero data retention (Legacy ZDR) arrangement, it covers these calls in the same way as other Messages API calls. One exception needs checking per model: some models have their own data retention requirement, which applies wherever they're offered.